# Questions and answers on the safeguards in hiring-review

The hiring-review skill belongs to the employment-legal plugin in Anthropic's claude-for-legal repository and guides Claude through reviewing an offer letter. Several of its instructions concern what gets flagged, separated or labeled.

**What does a review cover?**
It covers jurisdiction, classification, restrictive covenants and background check compliance. The skill also tells Claude to flag whatever hits the jurisdiction-specific escalation table.

**What if the hire is somewhere the company's jurisdiction table does not list?**
Claude is to treat it as a new jurisdiction and say that this is the first hire in that state, that the table doesn't cover it, and that research is needed before the offer goes out.

**Can one matter's files be read during another matter's review?**
Only when `Cross-matter context` is `on`; otherwise the skill says never. The question arises only where matter workspaces are enabled. For in-house users they are off by default, and the skill uses practice-level context.

**How is a matter chosen when workspaces are enabled?**
With no active matter, Claude asks the user either to say `practice-level` or to run this command:

```
/employment-legal:matter-workspace switch <slug>
```

The active matter's `matter.md` is loaded, and outputs go to `~/.claude/plugins/config/claude-for-legal/employment-legal/matters/<matter-slug>/`.

**How can a reader tell where a citation came from?**
Each one is to be tagged. Connector results carry `[Westlaw]`, `[CourtListener]` or the MCP tool name. Web results carry `[web search — verify]`, citations recalled from training data carry `[model knowledge — verify]`, and those the user supplied carry `[user provided]`. The skill says the `verify` citations have a higher fabrication risk and come first for checking, and it forbids stripping or collapsing the tags.